`oci://us-docker.pkg.dev/anthropic-public-registry/charts/mcp-tunnel` is the OCI location of Anthropic's Helm chart for MCP tunnels, a research preview feature of Claude Platform. Passing it to `helm show values` prints the chart's default values, which can be redirected into a file. For chart version 2.1.0 the command is:

```bash
helm show values \
  oci://us-docker.pkg.dev/anthropic-public-registry/charts/mcp-tunnel \
  --version 2.1.0 > values.yaml
```

The resulting `values.yaml` is the file you edit to set federation details and routes.